**Semantic retrieval with Voyage AI: the three steps**

Semantic retrieval ranks documents by meaning, using embeddings, which are numerical vectors that represent text. Anthropic does not offer its own embedding model, and Voyage AI by MongoDB is one provider that Claude Platform developers can use. The procedure has three steps. First, every document in the corpus is converted into a vector with a model such as `voyage-4`. Second, the query is converted into a vector. Third, a nearest neighbor search selects the most relevant document according to distance in the embedding space.